"If no developer can filter out our company instruction file, is it safe to put our command bans in it?" Hana, a platform lead at an online retailer, asked this while rolling out Claude Code.

It isn't enough. The file she means is the managed CLAUDE.md, which an organization deploys for all users on a machine. Developers can skip other CLAUDE.md files with the `claudeMdExcludes` setting, and that setting can't remove the managed one. There is still a gap: when a developer starts a session with CLAUDE.md loading switched off entirely, the managed content is missing from that session too.

Hana should treat the managed CLAUDE.md as guidance. For commands that must be blocked, she should use Claude Code's managed settings, such as `permissions.deny`, which the client enforces whatever Claude decides.